Suppose the key management service that holds your Claude Platform workspace's customer-managed key (CMEK) becomes unreachable. Messages API calls may succeed for up to another hour, and then they fail with status 503. These failures are retryable, and the fix is to restore access to the key management service. The error code that identifies this case is `cmek_key_unreachable`. CMEK, encryption under a key you keep yourself, comes with Enterprise Data Controls or with Enterprise Frontier Safeguards, which is in beta.